**Semantic, stable identifiers in tool results**

Semantic, stable identifiers, for example slugs or UUIDs, are what a tool should return to Claude in preference to opaque internal references. The advice is half of designing high-signal tool responses for the Claude API. The other half is field selection: include just the fields Claude needs for reasoning about its next step. A bloated response wastes context and makes it harder for Claude to extract the part that matters.